A subtitle studio emails its editors a one-line status for each bulk job sent to Claude, and the current template has only two slots: "done" and "failed." The Message Batches API reports finer detail. Every Message Batch object includes `request_counts`, which tallies the batch's requests in five counters: `processing`, `succeeded`, `errored`, `canceled` and `expired`. A two-slot template would lump errors, cancellations and expirations together, so the developer gives each counter its own slot.

Right after a two-request batch is created, the response shows both requests still being worked on and zero everywhere else:

```json
{
  "request_counts": {
    "processing": 2,
    "succeeded": 0,
    "errored": 0,
    "canceled": 0,
    "expired": 0
  }
}
```

A `succeeded` value of 0 at creation is expected, since the batch has only just been accepted for asynchronous processing.